Microsoft sign-in lets the Claude for Microsoft 365 add-in connect to Foundry or a gateway with the work account that's signed in to Office. It applies when the organization's Connection page in the Enterprise Admin Console uses Microsoft Entra ID to sign in to Foundry or the gateway. The add-in uses the Entra app on that page and renews the token itself. For Foundry, the page must name the resource, tenant ID, and client ID. The feature works only in Microsoft's commercial cloud, and only where Office itself signs in for the add-in.